A business development rep has worked through every prospect on her list and needs fresh names that resemble the customers her company serves best. She also wants those names to end up in her CRM, the system that holds her company's customer records.

For Clarify users, the Clarify plugin for Claude covers both steps. Its Claude marketplace listing says that users can find and import new leads that match their ICP directly from the conversation. ICP stands for ideal customer profile, a description of the kind of customer a company most wants to reach. Two of the plugin's tools are named for these steps:

- `find-leads`
- `import-leads`

After connecting Clarify to Claude, the rep can ask in natural language for leads that match her ICP and then ask for them to be imported, without leaving the conversation.